A developer who wants smaller Messages API requests may search for "thread" and come across session threads. Those are part of Claude Managed Agents and are a different feature. For a Claude Messages API conversation in which each later turn sends only the new messages plus the previous response `id`, the feature to look for is message threads, currently in beta.